**Replenishing Claude API usage credits automatically**

An organization on standard rate limits may want its Claude API usage credits topped up without manual action, so that service continues uninterrupted. It can define a threshold, and on reaching it the account bills the card on file to refill the credits. The chosen limits have a second job: they protect against unusually high consumption if an API key leaks or the code contains an error, so they should not be picked casually. The setting is called auto-reload and is found in the Claude Console at platform.claude.com/spending/billing, the Billing page.